**Giving a whole team the same daily rhythm**

A team can open and close each day with the same one-page format, which removes the "what did I miss" question from standup. One person's channel list, priority rules and tone can reach everyone, because in Claude Cowork those choices are held in skills that person has customized. The way to spread them is to share the customized `/start` briefing skill and `/update` wrap skill with teammates.